**Claude Managed Agents next to the Messages API for repeated steps**

Claude Managed Agents is an alternative to the Messages API when a large job applies the same step to many items. Either surface can be used to build such a job. Picking Managed Agents means accepting two trade-offs. The first concerns maturity, since the product is in beta. The second concerns input: the files that the job works on have to be uploaded, or a GitHub repository has to be mounted.